Code acceptances and rejections, the conversation data associated with them, and reports sent with the `/bug` command all count as feedback that Anthropic says it collects. The statement appears under the heading "Data collection, usage, and retention" in the README for Claude Code, Anthropic's agentic coding tool, and it applies when a person uses Claude Code. Acceptances and rejections are given there as examples of usage data.